**Q: A consultant insists that any ticket-handling agent on Claude Managed Agents must be broken into several agents. Is that the only safe option?**

No. For an agent that acts on untrusted input (text that someone outside your team can write), Claude Managed Agents, which is in beta, has three recommended designs:

1. **Human approval.** Set the `always_ask` permission policy on the powerful tool, so a person approves each call.
2. **One narrow custom tool.** Your application runs the tool, checks its input and holds the credential.
3. **A split of reading from acting.** A lead agent, a fetcher and a writer divide the work in one multiagent session.

Anthropic's example support agent reads customer tickets and uses the second design, not the split. It reaches the order API through a single custom tool, `lookup_order`.